A game writer named Theo has two jobs for his AI agent. It should draft help pages that follow clear rules, and it should also write with a distinct personality when a story calls for one. He wonders whether a single package can cover both kinds of writing.

Writing Skills, a plugin in the Claude marketplace, divides its contents along that line. Its listing counts 16 writing-style skills for AI agents in total: 9 are measurable writing frameworks and 7 are character voices. The frameworks that the listing names include plain language, AP journalism and Orwell's rules, which fit Theo's first job. The 7 character voices correspond to his second.

All 16 come as portable SKILL.md files. Theo can find the plugin at claude.com/marketplace/plugins/writing-skills, although the listing's summary does not name the individual voices.